A corporate lawyer is weeks from closing an acquisition and needs a clear list of what each side must do, while the board has asked whether the company's oversight of AI has holes. Anthropic partnered with legal tech companies and law firms to build artifacts, interactive tools in the Claude for Legal gallery, and two of them address these needs. Obligations Checker, built by Foley & Lardner, reviews agreements for both parties' obligations, helping validate expectations before closing and track them afterward. AI Governance Benchmark, built by Goodwin, benchmarks a company's approach to AI governance to surface potential gaps. Both can be tested and adapted from the gallery. On October 28, 2026, Anthropic said further artifacts were coming from Legora and Orrick.